To have Claude Code check code style after each Write or Edit tool call, store a checker script under the project's `.claude/hooks/` folder and register it as a command hook:

```json
{
  "hooks": {
    "PostToolUse": [
      {
        "matcher": "Write|Edit",
        "hooks": [
          {
            "type": "command",
            "command": "${CLAUDE_PROJECT_DIR}/.claude/hooks/check-style.sh",
            "args": []
          }
        ]
      }
    ]
  }
}
```

The matcher selects the two tools, and the path placeholder `${CLAUDE_PROJECT_DIR}` ties the script to the session's starting directory. The event that supplies the after-the-call timing is `PostToolUse`.